Standards Track, Informational and Process are the three categories available to someone writing a Model Context Protocol proposal, or SEP. The author picks one and enters it in the `Type` line of the markdown file's header. That set of choices is laid out in SEP-1850, an MCP process proposal from 2025-11-20 that has since reached Final status. It is kept as a record of what was accepted, and the current specification and changelog govern anything newer.